Many talented people cannot sell themselves properly, so one recruiting company lets candidates define the areas they excel at during its AI-conducted interviews. The company is micro1, which runs those interviews with Claude. The reasoning comes from its CRO, William Almeida, who said in Anthropic's case study that micro1 wants "to give everyone a voice."